**Q: I don't want to fiddle with scroll speed in Claude Code's fullscreen view. Is there a quicker way to move through a long conversation, or a way to get my terminal's normal scrollback again?**

Both are available. With fullscreen rendering, Claude Code handles scrolling of the conversation itself. Pressing `PgUp` or `PgDn` moves half a screen at a time, and your mouse wheel speed stays as it is.

If you prefer your terminal's native scrollback, switch to the classic renderer by running this at the Claude Code prompt:

```text
/tui default
```

Should you later want a faster wheel in fullscreen rendering, `/scroll-speed` raises the lines per notch, except in the JetBrains IDE terminal.